**Can it change anything, and how much setup is there?**

The owner of a company's design system gets a request from developers who want to link it to Claude through Tseha, a listing in the Claude marketplace. He has three questions. Can the connection modify anything? Does it cover everything at once? Must developers ask for the standards each time?

Tseha is read-only, which answers the first question. It is scoped per project, which answers the second.

On the third, Tseha's listing describes two steps for the user: connect it and sign in. After that, the listing says, Claude automatically pulls the organization's standards, components and tokens (theme values such as colors and spacing) whenever it helps with design or front-end work. The result that the listing claims is AI-generated code that stays consistent with the organization's system.